The Claude Enterprise Analytics API is something you get access to first, before you create an Enterprise Admin API key that carries `read:analytics`. The Compliance API has a matching precondition: enable it before creating a key with any of its scopes. An Enterprise Admin API key is the credential that programs use to manage or report on a Claude Enterprise organization, and these two steps come ahead of key creation in claude.ai.